One name appears in three places when a Claude Enterprise MCP tunnel is deployed through Argo CD: on the install, on the destination namespace, and on the Application. Taking over an Application that a live tunnel stack already uses is harmful, since the running stack gets replaced. With a new Application named and aimed at its namespace, the chart still needs your settings, and these belong inside the `source` block under `helm.valuesObject`.